**Q: I rely on jumping to a function's definition and listing everywhere it's used. Can Claude do that kind of precise navigation in Claude Code?**

Yes, once you install a code intelligence plugin for your programming language. The plugin gives Claude in Claude Code precise "go to definition" and "find references" navigation, the two operations you describe. Pick the plugin that matches the language of your project.

This navigation helps when you ask Claude Code to find relevant code, for example with prompts like "find the files that handle user authentication" or "trace the login process from front-end to database". Alongside the plugin, it helps to be specific about what you're after and to use the domain language of the project in your prompts.